It is Friday afternoon, and an operations analyst at a consulting firm has a client's encryption key in hand but not the ID that identifies this client in Claude Platform. She plans to register the key now and link it to the client on Monday.

That plan fails with the Claude API's beta Create External Key endpoint (`POST /v1/organizations/external_keys`). The link is the `user_profile_id` parameter, which binds a key to a user profile, the object that represents one of your customers. A user profile ID cannot be added to a key after creation. A key created without one can only be attached to a Workspace that has no user profile, so it could never be attached to a Workspace that has the client's profile.

She should wait and send `user_profile_id` in the create request. Omitting the field is right only for the firm's own key, never for a customer's.